**Q: My Managed Agents client has to survive dropped streams, and we may deploy on a platform I haven't vetted. Can the `claude-api` skill advise on either?**

Both are in scope. For Claude Managed Agents (beta), the skill's client patterns include lossless stream reconnect, the `processed_at` gate between queued and processed, interrupt handling, file-mount pitfalls and credential handling. Its language-specific docs show how to create persistent agents, start sessions, stream events and handle tool confirmations.

On deployment, the skill tells Claude which platforms support Managed Agents. Not all of them do, and on one that doesn't, the alternative is the Messages API with tool use.